**New to Claude Code here. I asked Claude to read a URL and something called `web-fetch` showed up. I never set that up. What is it?**

It ships with Claude Code. `web-fetch` is a built-in subagent, meaning a helper with its own context window, and its job is reading web pages for Claude.

The flow has three steps. Claude calls the Agent tool and hands `web-fetch` the URL together with a question about the page. The subagent then calls the WebFetch tool and reads what comes back. Finally, it returns an answer to Claude, which uses it in its reply to you.